A publishing designer at a research firm wants all the figures in a report to share one look and asks which settings control it. The Python script header in Task 4 (Chart Generation) of the initiating-coverage skill, in Anthropic's anthropics/financial-services repository, sets the style globally, with `plt` standing for matplotlib.pyplot and `sns` for seaborn:

```python
plt.style.use('seaborn-v0_8-darkgrid')
sns.set_palette("husl")

DPI = 300
FIGURE_WIDTH = 10
FIGURE_HEIGHT = 6
TITLE_FONT_SIZE = 14
AXIS_FONT_SIZE = 12
LABEL_FONT_SIZE = 10
```

The first line selects the `seaborn-v0_8-darkgrid` style and the second the `husl` color palette. The constants define a resolution of 300 DPI, which matches the task's required output of PNG or JPG files at 300 DPI, and a figure size of 10 by 6. Font sizes step down from 14 for titles to 12 for axes and 10 for labels.